A consultant who customizes software for advisory practices is asked to give one of Anthropic's advisor agents a few extra tools so it can do more on its own. The README of the Claude for Financial Advisors plugin gives three pieces of advice to anyone adapting its agents. Keep the read-only and shell rules in place; these include limiting file-parsing subagents to read-only tools and denying shell tools to connector-reading subagents. Prefer connectors that expose read-only tools. Do not widen any agent's tool list without reviewing what that agent ingests. The last point applies directly to the consultant: the plugin's subagents read untrusted third-party content such as prospect statements, client emails and CRM notes, so she should check what the agent reads before adding a tool.